# Before the session: token and initialization in the Zoom Video SDK on Android

The Zoom plugin is a Claude plugin for planning, building and debugging Zoom integrations. It sits in the `partner-built` folder of Anthropic's `knowledge-work-plugins` repository on GitHub. Its Video SDK skill contains a page titled "Android Lifecycle Workflow", at `skills/video-sdk/android/concepts/lifecycle-workflow.md` within the plugin, which lays out the order in which an Android app works with the Zoom Video SDK.

That page opens with a flowchart of eight stages. The app fetches a token from the backend, initializes the Video SDK, joins the session, binds event listeners, starts local media, handles remote user/media events, leaves the session, and finally cleans up listeners and media. Each stage leads to the next in a single line, with no branches.

A numbered operational sequence follows the flowchart, and its first two steps cover everything that happens before the app enters a session.

The first step belongs to the app and its backend. The Android app requests a token from the backend, using the app's auth context. At this point the SDK has not been initialized and no session has been joined, so the token is the first thing the workflow obtains.

The second step brings in the SDK. With the token already obtained, the app initializes the SDK and registers its core listeners, the event listeners through which it receives events. The plugin words the step as "Initialize SDK and register core listeners." Both actions come before the join, which is the third step of the sequence.

In short, the Zoom plugin's preparation order on Android is token, then initialization with core listeners, then the session.